**Static conventions or changing facts: CLAUDE.md versus a hook**

In Claude Code, fixed project conventions fit best in CLAUDE.md, their standard home, since it needs no script to load. Information that varies calls for a hook. Examples include the branch or deployment target in use, enabled feature flags, the test command matching the file that was just edited, directories that are read-only in a given worktree, your assigned open issues, recent CI results, and content fetched from an internal service. A hook hands such details to Claude in its `additionalContext` field.